The `vendor-ai-review` skill in Anthropic's claude-for-legal repository lists three things it does not do. It doesn't review the DPA (data protection) provisions of the same agreement, and points to `/privacy-legal:dpa-review` if that plugin is installed. It doesn't decide whether to accept terms outside the configured fallback positions, and routes those per the escalation table in `~/.claude/plugins/config/claude-for-legal/ai-governance-legal/CLAUDE.md`. It also doesn't evaluate vendor security posture beyond what is in the agreement, which it calls a security team function.